A user who wants to stop Claude's repeated passes over a prompt does not have to wait for the iteration limit, or for Claude to output the completion promise, the text that marks the task as finished. Cancelling is possible at any time while the loop is running, and it takes one command:

```
/cancel-ralph
```

This is the cancel command of the Ralph Loop plugin from the Claude plugin marketplace, whose sessions begin with `/ralph-loop`.